A customer success manager looks after whole client companies, not single sales. A colleague has suggested a plugin that gives Claude the team's customer history, and he wants to know which of its functions are aimed at the company level before he tries it.

The plugin is Backstory, which connects Claude to a team's deal and account history. Its Claude marketplace listing shows 18 tools. Five of them have "account" in their names, which is the level he works at:

- `account_company_news`
- `ask_sales_ai_about_account`
- `find_account`
- `get_account_status`
- `get_recent_account_activity`

The listing gives these tools by name only, so the names are his guide. They refer to company news, asking a sales AI about an account, finding an account, its status, and its recent activity. The other 13 Backstory tools do not carry the word "account."